`client.messages.create` in the Anthropic Python SDK can expose interleaved thinking, Claude's reasoning between tool calls. This Messages API request to Claude Opus 5.6 sends a question, Claude's `tool_use` response, and a `tool_result` with the matching `tool_use_id`. The loop then prints each block according to its type.

```python
client = anthropic.Anthropic()
tool_use_id = "toolu_01D7FLrfh4GYq7yT1ULFeyMV"

response = client.messages.create(
    model="claude-opus-5-6",
    max_tokens=16000,
    thinking={"type": "adaptive", "display": "summarized"},
    tools=[{
        "name": "get_record",
        "description": "Get a product or supplier record by ID.",
        "input_schema": {
            "type": "object",
            "properties": {"id": {"type": "string"}},
            "required": ["id"],
        },
    }],
    messages=[
        {"role": "user", "content": "Will product MUG-7 sell out before a reorder lands?"},
        {"role": "assistant", "content": [
            {"type": "tool_use", "id": tool_use_id,
             "name": "get_record", "input": {"id": "MUG-7"}}]},
        {"role": "user", "content": [
            {"type": "tool_result", "tool_use_id": tool_use_id,
             "content": "stock: 140, sales by week: 20, 35, 61, suppliers: SUP-2, SUP-5"}]},
    ],
)

for block in response.content:
    match block.type:
        case "thinking" if block.thinking:
            print(f"Thinking: {block.thinking}")
        case "tool_use":
            print(f"Tool call: {block.name}")
        case "text":
            print(block.text)
```